It's past midnight, and Luis, a restaurant manager, has finally called a crisis helpline he saw in Claude's support banner. Nobody has picked up yet. He is on hold and wondering whether to give up.

Helplines sometimes have wait times when demand is high, and Luis has three ways to handle one. He can stay on the line. He can try a different method, such as chat instead of phone. He can also contact an alternative helpline, because claude.findahelpline.com, the directory of crisis helplines, lists multiple options for most locations.

For a medical emergency, an active injury, or immediate physical danger, Luis should contact emergency services (911 in the US or Canada, 112 in much of Europe) or go to the nearest emergency room.